# Two clocks in a Safety Case investigation

A Safety Case is a case that Anthropic sends to your organization, and your team has 7 calendar days to investigate and respond. The Safety Cases API, a beta part of the Compliance API, supplies the evidence. Each Safety Case has a `transcripts` field that lists flagged messages, and you fetch each of them by its `item_id`.

The response window is one clock. The messages run on a second, separate one. Every read reports `content_expires_at`, a time no later than 28 days after the message's own `created_at`. The count starts when the message was created, not when the Safety Case opened, and an open Safety Case adds no time.

Consider a message created on November 1 and listed in a Safety Case that opens on November 25. The team may respond until December 2, but the message expires by November 29 at the latest. It can also become unreadable before its `content_expires_at`, so that field is an upper bound. The working rule is to read and save every listed message as soon as the Safety Case arrives.

With the Python SDK, the read is one call:

```python
import anthropic

client = anthropic.Anthropic()

item = client.beta.compliance.review.items.retrieve("msg_01XFDUDYJgAACzvnptvVoYEL")

print(item.to_json())
```

What you save is a modified record of the exchange. `details.content` contains the stored `request` and `response`, with `response` set to `null` when none was stored. Anthropic shortens some URLs to their host, redacts MCP server tokens, and strips thinking blocks. An image or a document may appear as resized images or as a placeholder.